**Worked example: planning a FHIR conversion with Claude Code**

An integrator has healthcare data in one system and needs it converted to FHIR format, then served through a FHIR-compliant REST API. Both tasks are among the uses for which the FHIR Developer agent skill was designed, along with clinical data validation. The integrator would like to avoid writing all of the code from scratch, so the skill for Claude Code is a match.

Setup comes first. In Claude Code, the integrator adds the marketplace and then installs the plugin:

```
/plugin marketplace add anthropics/healthcare
/plugin install fhir-developer@healthcare
```

The work then breaks into questions, each tied to knowledge that the skill supplies about HL7 FHIR R4, the healthcare data exchange standard.

1. What shape should the converted data take? The skill's knowledge of FHIR resource structures applies here.
2. Which fields must be filled in, and which may be left out? Cardinality rules, the distinction between required and optional fields, answer that.
3. How are coded values handled? The skill covers the LOINC, SNOMED CT and RxNorm coding systems.
4. How should the API and its checks be written? Claude Code can draw on the skill's RESTful API patterns for the API and on its validation implementation patterns for the checks.